**Verifying `digest` on a file uploaded from Claude**

The `digest` field of a file argument is the SHA-256 of the file's bytes in base64url with no padding. It appears in tool calls that Claude makes under the experimental File Uploads and Downloads extension (`io.modelcontextprotocol/files`). To verify it, a remote MCP server hashes the bytes itself or compares a SHA-256 that its storage computed. A value from the client doesn't verify the file, and neither does a weaker hash.